Mounting a memory store on a Claude Managed Agents deployment through Terraform involves up to three settings: which store to mount, in which access mode, and with what guidance for the agent. The store has to be one that belongs to the caller's own organization and workspace, identified by an ID of the form `memstore_...`. The Anthropic Terraform provider names these optional settings `memory_store_id`, `access` and `instructions`, and groups them under `resources.memory_store` in `anthropic_beta_deployment`.

```terraform
memory_store = {
  memory_store_id = "memstore_..."
}
```